Working out why views or watch time dropped on a YouTube channel takes several steps, and so does identifying the topics, formats and traffic sources that drive growth. For multi-step work of this kind on a user's own channels, the Claude plugin Windsor.ai for YouTube & Video includes a YouTube analyst for Windsor.ai called video-analyst.